**Q: Am I reading it correctly that the dcf-model skill's Bull case lowers the discount rate as well as raising growth?**

Yes, it does both. The dcf-model skill in Anthropic's financial-services repository defines three cases for its discounted cash flow models, named Bear, Base and Bull, and the Bull case uses a lower weighted average cost of capital (WACC) that reflects a reduced risk premium.

On growth, the Bull case takes optimistic revenue growth at the high end of projections and a higher terminal growth rate of 3.5-5.0%, compared with 2.5-3.0% in the Base case. It also assumes significant margin expansion and reduced capital expenditure (CapEx) intensity. Setting the case selector to 3 selects it.